Your own certificate authority (CA), shared between clusters, is the best practice for a Claude Enterprise MCP tunnel that runs on several clusters. A tunnel holds at most two CAs, and every install of the tunnel stack with a setup token adds one. When the clusters use one shared CA of your own, they occupy a single slot between them, which keeps the second slot open for a CA replacement. On Helm, the `tunnel-ca` Secret holds your own CA, and its name changes when you replace that CA.